Null seat fields, null invite fields and null adoption rates in an activity summary are expected when the request was scoped to a group. Seat and invite figures are organization-wide and the adoption rates derive from them, while a scoped series is recomputed from the activity of the matching groups' members. The cause is `filter[]=rbac_group_id:{id}`, the RBAC (role-based access control) group filter of Get Activity Summaries, `GET /v1/organizations/analytics/summaries`, a beta Claude API endpoint for Claude Enterprise organizations with a `read:analytics` key.